After three years of releases, a backend engineer at a logistics company has inherited a long list of on/off switches for features. He needs to add one for an upcoming release and suspects that many old ones are no longer needed.

These switches are feature flags, and his team keeps them in GrowthBook, an open source feature flagging and experimentation platform. The GrowthBook MCP Server, offered in the Claude marketplace as the Growthbook plugin, has six tools for them:

- `create_feature_flag`
- `create_force_rule`
- `get_feature_flags`
- `list_feature_keys`
- `get_stale_feature_flags`
- `generate_flag_types`

Going by the names, `create_feature_flag` fits the new switch, and `get_stale_feature_flags` fits his worry about leftovers. He makes his request to Claude in ordinary language, as in the plugin's own example: "Create a feature flag called `new-checkout` that defaults to `false`".